**How to make a first request to the Compliance API Activity Feed**

This procedure confirms that a key works and shows what an activity record looks like.

1. Choose a key with the `read:compliance_activities` scope. Either a Compliance Access Key (`sk-ant-api01-...`) holding that scope or an Admin API key (`sk-ant-admin01-...`) is accepted.
2. Request a single activity with cURL:

```bash
curl --fail-with-body -sS \
  "https://api.anthropic.com/v1/compliance/activities?limit=1" \
  -H "x-api-key: $ANTHROPIC_COMPLIANCE_ACCESS_KEY" \
  -H "anthropic-version: 2026-10-21"
```

3. Read the result, which has this shape:

```json
{
  "data": [
    {
      "id": "activity_01DeFgHjKmNpQrStUvWxYzAb",
      "created_at": "2026-04-10T08:09:10Z",
      "organization_id": "org_01Wv6QeBcDfGhJkLmNpQrSt8",
      "organization_uuid": "abcdef01-2345-6789-abcd-ef0123456789",
      "actor": {
        "type": "user_actor",
        "email_address": "user@example.com",
        "user_id": "user_01TuVwXyZaBcDeFgH2JkLmN4",
        "ip_address": "192.0.2.34",
        "user_agent": "Mozilla/5.0..."
      },
      "type": "claude_chat_created",
      "claude_chat_id": "claude_chat_01CdEfGhJkMnPqRsTuVwXyZa",
      "claude_project_id": "claude_proj_01KGp4eZNug9ri4kE35RSppq"
    }
  ],
  "has_more": true,
  "first_id": "activity_01DeFgHjKmNpQrStUvWxYzAb",
  "last_id": "activity_01DeFgHjKmNpQrStUvWxYzAb"
}
```

The `data` array holds the activities, while `has_more`, `first_id`, and `last_id` support paging. In this record, `actor` identifies a user by email address, user ID, IP address, and user agent, `type` says that a chat was created, and `claude_chat_id` and `claude_project_id` point to the chat and project involved.

4. Raise `limit` for real use. Leaving it out yields up to 100 activities per response, and the largest permitted value is 5,000. Ordering is newest first, and activities with the same `created_at` are ordered by activity ID.

The `x-api-key` header does not apply everywhere. On Claude Models on Google Cloud (Anthropic managed) and on Claude Platform on AWS, send the request to that platform's base URL and authenticate with that platform's credentials in place of a key.